Revealing a prospect's phone number uses additional credits, and a number is returned only where one is available. Those are the conditions on phone data when a Claude user enriches people through Apollo, the B2B sales intelligence and sales engagement platform. The same person enrichment also provides work emails. This capability belongs to the Apollo.io connector in the Claude marketplace.